**Q: Our on-call engineers live in Slack. Is there anything in Anthropic's plugin repo that helps @Claude with that work specifically?**

There is. The `claude-tag-oncall` plugin in the `anthropics/claude-tag-plugins` repository provides oncall support for @Claude in Slack. It covers five kinds of work: alert triage, incident investigation, sitreps (situation reports), postmortems and rotation handoff. It is a different plugin from `pagerduty`, which lives in the same repository and connects the agent to PagerDuty's incidents, who's on-call, schedules, escalation policies and services. Each of these is its own plugin, so a workspace chooses which to install.